After approving Google's consent screen in the browser, a user of Claude Desktop on third-party inference doesn't have to sign in again for the BigQuery token to refresh, because the app automatically requests offline access and renewal happens in the background. Every user performs that approval individually once the organization's BigQuery MCP server is configured. It starts with the **Add** button beside **BigQuery**, listed under **From your organization** in **Plugins**.